**Sharing one key across `us`, `eu`, and `global`**

Covering all three regions (groups of endpoints) with a single Cloud KMS key is allowed in Enterprise Frontier Safeguards (EFS, beta) for Claude on Google Cloud, but access is granted region by region. Each region's key service account needs `roles/cloudkms.cryptoKeyEncrypterDecrypter` and `roles/cloudkms.viewer`, so three regions take six grants. This loop issues them with `gcloud kms keys add-iam-policy-binding`:

```bash
for region in ar-us ar-eu ar-global; do
  for role in cryptoKeyEncrypterDecrypter viewer; do
    gcloud kms keys add-iam-policy-binding KEY \
      --project=KEY_PROJECT_ID --keyring=KEY_RING --location=LOCATION \
      --member=serviceAccount:cmek-service@pinnacle-antfort-${region}.iam.gserviceaccount.com \
      --role=roles/cloudkms.${role}
  done
done
```